**Why an agent's files survive an idle period**

Suppose an agent installs a package, writes several files, finishes its turn, and waits for more input. Those files, the package, and the rest of the filesystem are kept, because Claude Managed Agents (beta) checkpoints a session's sandbox as the session becomes idle. The checkpoint covers the sandbox's entire state. Later work can rely on it only within the 30 days that follow sandbox creation; past that point, resuming gives the session a fresh sandbox.